Five of the nine lessons in one Anthropic course deal with writing evaluations (evals) using promptfoo. The sequence begins with "Promptfoo for evals: an introduction" and continues with "Writing classification evals with promptfoo" and "Custom graders with promptfoo". It finishes with two lessons on model grading, "Model-graded evals with promptfoo" and then "Custom model-graded evals with promptfoo". Numbered 5 through 9, they close the prompt evaluations course in the anthropics/courses repository on GitHub.